Converting nanosecond timestamps to standard floating-point data types rounds them, and the rounding introduces a false timing pattern into later analysis. Both people and models often make this mistake. The pitfall appears in a test where models receive trade messages from several data feeds and must say which are worth combining, which requires keeping full timestamp precision. That test is the market-data evaluation run by the trading firm Optiver.